When you build a request for an organization's token usage broken out by dimension, the Claude API defines one header that takes a list and one that takes a single string. The list holds beta values and goes in `anthropic-beta`. The string is optional and goes in `anthropic-version`. These are the two headers of `GET /v1/organizations/analytics/usage`, the Get Token Usage By Dimension endpoint, which is in beta and returns a 400 error to organizations with HIPAA readiness enabled.